Three Linear values go into the `.env` file of the Linear × Claude Managed Agents bridge: a client ID, a client secret and a webhook secret. They come from an app whose webhook points at `<url>/linear-webhook` and subscribes to Agent session events, and whose callback is `<url>/oauth/callback`, where `<url>` is the public address of the bridge. A Developer URL is also filled in, but it is cosmetic and any real `https://` URL will do. The path to create this Linear OAuth app is Administration → API → OAuth Applications → Create new.